`/law-student:study-plan`, a skill in the law-student plugin of Anthropic's claude-for-legal repository, has four modes, each chosen by a flag: `--build`, `--update`, `--status` and `--cram`. The `--build` mode is the default and creates a fresh plan. More precisely, the skill's routing makes `--build` the default when no plan exists and `--update` the default when one does. Its argument hint lists all four:

```yaml
argument-hint: "[--build | --update | --status | --cram]"
```